**Claude as a grader of LLM outputs**

Claude can grade the outputs of a large language model (LLM). The method, as described in the Claude documentation used by the Claude Cookbook guide "Retrieval augmented generation" (July 2, 2024), has three parts. Claude receives the output to be graded. It also receives a detailed rubric, meaning the criteria for evaluation. It is then asked to evaluate the output against that rubric and determine whether the output is correct.